# A pairing session: the respond call timed out

Two engineers are looking at a Python SDK script that answers a Safety Case, Anthropic's request to investigate flagged messages, through the beta Safety Cases API on Claude Platform. `ANTHROPIC_ADMIN_KEY` holds a Console Admin API key.

```python
client = anthropic.Anthropic(api_key=os.environ["ANTHROPIC_ADMIN_KEY"])

case = client.beta.compliance.review.cases.respond(
    "rvc_01Hq3Zt8KpWv5NcR2yLbXs7D",
    determination="no_violation",
)

print(case.status.type)
```

**Ines:** The connection dropped before anything printed. I can't tell whether Anthropic got it.

**Tomas:** Run it again without touching the arguments. If the first attempt landed, the same response gets a 200 and nothing changes.

**Ines:** I left out `policy_categories`. Could that have been the problem?

**Tomas:** No. The one field that's always required is `determination`, which is `violation` or `no_violation` for the whole case. Categories are mandatory only with `violation`. For `no_violation` you omit them or pass an empty list.

**Ines:** What do I look for when the retry comes back?

**Tomas:** A 200 with the Safety Case in its closed state and `status.reason.type` set to `responded`. That's the confirmation of receipt. The method returns the case object, so the last line prints its status type.

**Ines:** Suppose the reviewer calls in an hour and says it should have been `violation`.

**Tomas:** Then it's too late. `cases.respond` closes the Safety Case and the answer is final. A different valid response to a closed case gets a 400 error, and `error.details.error_code` reads `case_closed`.

**Ines:** So the retry handler resends what we stored and never rebuilds the response from newer notes.

**Tomas:** Right, and a person signs off on the finding before the script runs the first time.